**Shortest way to print the ID of every Claude message batch from Ruby?**

Call `auto_paging_each` on the list response. List methods in the Claude API are paginated, meaning results come back one page at a time. The Anthropic Ruby SDK attaches an auto-paginating iterator to each list response, and that iterator requests further pages as they are needed:

```ruby
anthropic = Anthropic::Client.new
page = anthropic.messages.batches.list(limit: 20)

page.auto_paging_each do |batch|
  puts(batch.id)
end
```

Your block receives one batch at a time, and you write no code to ask for the next page. Looping over `page.data` would give you only the items on the page you currently hold.